**Q: My colleague says the research summary from the clinical-trial-protocol skill stores the complete record of every trial it looked at. Is that true?**

That is mistaken. In Anthropic's clinical-trial-protocol skill (healthcare plugin, anthropics/healthcare repository), the research summary file `waypoints/01_clinical_research_summary.json` follows a data retention rule. It keeps structured summaries of the top 5-10 similar trials, the key FDA regulatory pathway information, and the design and endpoint recommendations. Full trial details beyond the summary are discarded. The resulting file is about 10-15KB.